**Q: Is zero data retention for Claude's URL-fetching tool all-or-nothing, or does the version string matter?**

The version matters. Claude's web fetch tool is eligible for zero data retention (ZDR), with restrictions that apply to Covered Models. On top of that, `web_fetch_20260209` and every later version are not eligible for Legacy ZDR or EFS ZDR by default. That group includes `web_fetch_20260309` and `web_fetch_20260318`.

The cause is dynamic filtering, in which Claude writes and runs code to filter fetched content before it reaches the context window. The basic `web_fetch_20250910` has no dynamic filtering and is outside that exception. On the newer versions, you can turn dynamic filtering off by setting `"allowed_callers": ["direct"]` on the tool.